Code Mode, an experimental Claude Code feature in which Claude writes JavaScript that makes several tool calls in one step, is meant for tasks that take many related tool calls. Three examples fit that description. One is a change that repeats across many files. Another is a search whose results need filtering before Claude reads them. A third is a set of independent commands that can run at the same time. Code Mode is off by default.